For high-volume work where token cost matters most, one current Claude model lists a starting price of $0.10 input and $0.50 output per million tokens. The low rate comes with the same 1M context and 128K max output as Claude Fable 5.1, along with adaptive thinking, a default effort of `medium`, and a June 2026 knowledge cutoff. That model is Claude Haiku 5.5, and its figures are "from" prices.